**Starting a $5 agent session from Python**

Five dollars is 500 cents, so a Claude Managed Agents (beta) session limited to that spend uses the amount `"500"`. The other two values leave no choice: `USD`, an uppercase ISO-4217 code, is the only supported currency, and the type is always `"limit"`.

```python
session = client.beta.sessions.create(
    agent=agent.id,
    environment_id=environment.id,
    budget={
        "type": "limit",
        "max_list_cost": {"amount": "500", "currency": "USD"},
    },
)
```

The dictionary is the session budget, handed to the Python SDK's `client.beta.sessions.create` as `budget`.